An unavailable default model used to stop Claude Code with an error. From version 2.1.332, released on November 25, 2026, Claude Code moved to an older model in that situation. Sessions in auto mode had one limit, which was that the replacement had to be a model auto mode accepts. The change covered two ways of choosing the model: a Default pick and the `--model default` flag.